Cowork in Claude Desktop is marked Covered under Anthropic's Business Associate Agreement (BAA) for a Claude Enterprise organization that has the HIPAA configuration applied, the setting that brings Claude Code (local mode) and Cowork (local mode) under the BAA. Coverage does not switch the feature on, though. Cowork in Claude Desktop is off until an Owner turns it on in Organization settings > Cowork.